**Migrating our Claude Enterprise MCP tunnel to new hardware. The new host is up. Do I remove the tunnel and re-add connectors to get rid of the old host?**

You don't need to touch the tunnel or its connectors. A tunnel can run on several clusters or hosts, each with its own install of the tunnel stack, and you can move it by adding an install and then removing the old one. Use the procedure for removing one cluster or host: it retires that single install and leaves the tunnel and its connectors in place. The exception is the last install. When the install you want gone is the only one left, the single-install procedure doesn't apply, and you remove the tunnel instead. With your new host added, the old one isn't the last.